**I figured setting `status` to `disabled` on the Claude Desktop configuration is a harmless pause. What do users actually see?**

It has visible consequences, so treat it with care. Writing `status` as `disabled` through the Admin API's `desktop_config` endpoint stops serving the configuration to users' apps, as though none had ever been saved. An app that is already running isn't interrupted. At its next launch, though, it shows a **Restart required** prompt, and clicking **Restart** returns that device to standard Claude Desktop, signed out. New sign-ins also stay in standard Claude Desktop while the configuration is disabled. Once you set it back to `active`, users who clicked **Restart** have to sign in again. Owners get an email alert when a write changes `status`.